Typing `yes` at Terraform prompts is muscle memory for a developer at a pet-grooming booking service. This time the prompt belongs to the file that builds a Google Cloud bucket for Claude's safety data, and the summary mentions something to destroy.

With customer-owned storage in Enterprise Frontier Safeguards (beta), the first `terraform apply` of `customer-bucket-setup-gcs.tf` has exactly one acceptable plan:

```
Plan: 42 to add, 0 to change, 0 to destroy.
```

Answer `yes` at `Enter a value:` only when that line appears. A plan with any other counts, like this developer's, gets `no`. Then download the file from the Claude Console again over the old copy, and rerun both `terraform init` and `terraform apply`. Should the second plan still differ, contact your Anthropic account team.